Elevator service firms query their repair manuals through a chatbot built on Claude in Microsoft Foundry. Its developer is ready to label traffic by service firm and has drafted a three-step plan. Then a teammate mentions that the deployment is hosted on Azure.

That detail changes the plan. The feature is user profiles, which attribute each request to an end customer through an ID, and the setup on Foundry depends on where the deployment is hosted. For deployments hosted on Anthropic, the steps are to create profiles in a Claude API organization, have the Anthropic account team link the organization that holds the Foundry resource, and then send IDs in the `anthropic-user-profile-id` header. Those steps are written for that hosting type only. With a deployment hosted on Azure, the developer's next action is to contact the Anthropic account team before sending any user profile IDs.